Knowing that someone works in patents or trademarks is not enough to decide which setup questions apply to them. A trademark team that does only brand protection can be spared questions on prosecution and docketing, and a patent team that only prosecutes can be spared the approval chain for litigation. For this reason Claude is instructed to record a sub-focus within each chosen IP area. The instruction comes from the cold-start-interview skill of ip-legal, a plugin in Anthropic's claude-for-legal GitHub repository.